A data engineer named Tomás launches Claude Code from a wrapper script a colleague wrote. When he tries to adjust how Claude's shell commands are confined, Claude Code refuses to let him.

The feature is Bash sandboxing, which limits where Claude's shell commands can write and which hosts they can reach. Tomás ran the `/sandbox` command, and it stopped with `Sandbox settings can't be changed here`. That message appears when any one of three keys is set in managed settings or with the `--settings` flag:

* `sandbox.enabled`
* `sandbox.autoAllowBashIfSandboxed`
* `sandbox.allowUnsandboxedCommands`

One key from the list is enough to cause the error. Tomás should run `/status` and read the **Setting sources** line to see which source applies. If his colleague's script passes these keys through `--settings`, he removes them and restarts Claude Code. If they come from managed settings, an admin has to change them.